**70+ callbacks to implement in the Zoom Video SDK for Windows**

More than 70 pure virtual methods need a definition when a C++ class receives callbacks from the Zoom Video SDK for Windows. Unused ones cannot be skipped; they get an empty override such as the line below. No fixed list is reliable across releases, since the set differs between SDK versions, so the header `zoom_video_sdk_delegate_interface.h` for the installed version is the place to check. The interface that declares these methods is `IZoomVideoSDKDelegate`.

```cpp
void onProxyDetectComplete() override {}
```